Income Statement Highlights is the historical table in the initiating-coverage skill's report template, in Anthropic's anthropics/financial-services repository. It covers a 3-5 year history, and its sample layout shows 2021 through 2024 followed by an LTM (last twelve months) column. The rows are Revenue with growth %, then Gross Profit, EBITDA and Net Income, each with margin %, and finally FCF (free cash flow). Amounts are in $M.